# Decision Guide: Matching a Job to a Claude Enterprise Example (Salesforce, J.Crew, T. Rowe Price)

A team that is looking for a published example close to its own work can start from the job to be done. The examples below come from articles on Anthropic's Claude enterprise announcements page in 2026.

**If the job is selling,** the closest match is the Salesforce in Claude plugin. Anthropic announced it as new on Dec 15, 2026, in the article "Bringing Salesforce into Claude". The plugin lets sellers do four things: research companies, prep for calls, review pipeline and draft CRM updates, where CRM stands for customer relationship management.

**If the job is helping people shop online,** the match is J.Crew's Style Advisor, described as new in an article dated Nov 12, 2026. Style Advisor uses Claude to give shoppers a more personalized experience, built around complete looks instead of individual products.

**If the job is investment research,** T. Rowe Price is the example. An article dated Sep 10, 2026 reported that the firm's portfolio managers and analysts were working with Claude and Claude Cowork on fundamental research.

**If the job is building tools for an investment team,** the same T. Rowe Price article applies, because it also reported that the firm's developers were building investment tools with Claude Code.

The examples differ in kind. Salesforce in Claude is a plugin that Anthropic announced for sellers, while the J.Crew and T. Rowe Price articles describe how particular companies use Claude.